**What did Anthropic announce in the "Also shipped this week: December 7–11" changelog post?**

That post, published on December 12, 2026, had two headlines. Developers could now pick up where they left off in Claude Code, and admins got new controls for Claude Code and for Claude Desktop on third-party (3P), the setup where Claude runs through a provider the organization chooses. The developer items covered undoing a cleared coding conversation and resuming a stopped workflow. The admin items covered the list of commands that run outside Claude Code's sandbox and, for 3P organizations, "Always allow" on connectors, Microsoft 365 firewall hosts, managed connector headers and live artifacts.